Each element of `usage.iterations` in a Claude Messages API response describes one sampling iteration. It carries a `type`, such as `"compaction"` for writing a summary or `"message"` for the main reply, plus `input_tokens` and `output_tokens`. With the threshold compaction beta (`compact-2026-01-12`, automatic summarization at a token trigger) enabled, the array is always returned, even when nothing was compacted.

```json
"iterations": [
  { "type": "compaction", "input_tokens": 180000, "output_tokens": 3500 },
  { "type": "message", "input_tokens": 23000, "output_tokens": 1000 }
]
```